A contractor is building a training tracker for several client companies. The request for staff's Claude course records works for one client, and for another it fails with a 400 no matter which parameters are removed.

The call is `GET /v1/organizations/academy/enrollments`, the Admin API endpoint that lists Claude Academy enrollments, and the error reads:

```
this endpoint is not supported for this organization type
```

This 400 concerns the organization behind the key. It appears when the key's organization isn't a Claude Enterprise organization, so changing sort order, page size or filters won't help. The solution is to use a key from a Claude Enterprise organization, specifically an Enterprise Admin API key with the `read:academy` scope. The tracker can match this message and tell the client that the organization type is the cause.